**Locations for custom output style files in Claude Code**

Custom output styles are Markdown files of instructions that set Claude's role, tone, and response format in Claude Code. Each file is saved at one of three levels:

- User: `~/.claude/output-styles`
- Project: `.claude/output-styles`
- Managed policy: `.claude/output-styles` inside the managed settings directory

Plugins are a further source, since a plugin can ship output styles in an `output-styles/` directory.